**`UnsupportedMCPValueError` by SDK language**

`UnsupportedMCPValueError` marks a Model Context Protocol (MCP) value that the Anthropic SDK's client-side MCP helpers couldn't convert because the Claude API doesn't support it. Three languages use another name, and one delivers it differently.

| Language | Error | Delivery |
| --- | --- | --- |
| Go | `UnsupportedValueError` | returned as an error |
| Java | `AnthropicInvalidDataException` | thrown |
| C# | `AnthropicInvalidDataException` | thrown |
| Other languages with helpers | `UnsupportedMCPValueError` | thrown |

The Rust SDK has no client-side MCP helpers.